**Q: How does spot-checking work in the claude-for-legal ai-tool-handoff skill?**

"Spot-check X%" is one of the trust levels that this corporate-legal plugin skill applies when Luminance, Kira or a similar bulk-review tool returns results. A random X% of the documents the tool flagged is sampled. For each one, the actual clause is read and compared with the tool's extraction. If the error rate is low, the batch is accepted. If errors are found, the sample is widened.

The level comes from the practice profile at `~/.claude/plugins/config/claude-for-legal/corporate-legal/CLAUDE.md`, and the skill follows the percentage set there: a profile that says spot-check 10% means checking 10%, not 100%. The sample is drawn from the flagged documents.